The `matter-update` skill of the litigation-legal plugin in anthropics/claude-for-legal defines three of its event types as follows. Procedural events are a motion filed or received, an order issued, a hearing held or a deadline set. Discovery events are a production made or received, depositions taken or a subpoena served. Substantive events are new facts, a key document surfacing or a ruling on the merits.